### Keys that survive when a policy helper takes over

Most of what sits in an MDM policy, a managed settings file, or HKCU stops counting once a policy executable gives Claude Code its settings, and host-supplied parent settings aren't merged either. A few keys keep their original home. Among them, `enforceAnthropicSignIn` still comes from the MDM policy or managed settings file, `inferenceIdpOidc` and its gateway address come from whichever of those names the helper, and `forceRemoteSettingsRefresh` is checked in any admin source before the helper starts. Apart from such exceptions, the managed settings, cross-source keys included, come from the `managedSettings` object that the `policyHelper` emits.